A product manager at a sales-training company wants trainees to be able to hide their messy home offices behind a different backdrop during practice calls. Before she announces the feature to customers, she needs to know which browsers can do it.

The calls run on the Zoom Video SDK for Web, and the feature is called virtual background. According to the Zoom plugin's Video SDK web reference in anthropics/knowledge-work-plugins, virtual background is supported on Chrome 80+, Firefox 90+ and Edge 80+. It is not supported on Safari, which the reference shows in its compatibility table and repeats in its Safari notes.

Two details belong in her announcement. Safari users won't have virtual background, although the table lists video and audio for Safari 14+. Firefox needs 90+ for virtual background, higher than the 75+ listed for its video and audio.